**Code review: prompt edit and vault teardown in a Managed Agents script**

The change under review is a Python maintenance script for Claude Managed Agents, written with the Anthropic SDK's `client.beta` methods. It shortens an agent's system prompt and retires a test user's vault, the resource that holds that user's GitHub credential.

```python
updated = client.beta.agents.update(
    agent.id,
    version=agent.version,
    system="You navigate GitHub repositories. Be terse.",
)

client.beta.vaults.archive(vault.id)
```

**Update call: approved.** The shape is right, with the agent ID given by position and both `version` and `system` given by name. Please keep `version=agent.version`. It states which version the script believes is current, so the edit is confirmed against a known state. Should a second process change the agent between our read and our write, our update gets rejected. That is the outcome we want, since the alternative would be overwriting the other process's work without notice.

**Teardown: changes requested.** The last line archives the vault and nothing else. Vaults and credentials have separate archive endpoints, and archiving a vault does not carry over to the credentials it holds. As written, the GitHub credential is left unarchived. Archive the credential before the vault:

```python
client.beta.vaults.credentials.archive(credential.id, vault_id=vault.id)
client.beta.vaults.archive(vault.id)
```

The credential call takes two IDs: the credential's own as the first argument, and the ID of its vault as `vault_id`. The vault call needs only `vault.id`.